**Q: I'm new to Claude Managed Agents. If I leave `system` out of my session overrides, the session runs with no system prompt, right?**

It's the opposite. In an `agent_with_overrides` object, which adjusts an agent's configuration for one session in Claude Managed Agents (beta), an omitted field is inherited from the agent version the session references. To remove a value, set the field to `null`, or to an empty array for a list field. Clearing works without exception for `system` and `skills`; `model`, `tools`, and `mcp_servers` each have restrictions.

This Python SDK session drops the prompt and skills while inheriting everything else:

```python
session = client.beta.sessions.create(
    agent={
        "type": "agent_with_overrides",
        "id": agent.id,
        "system": None,
        "skills": [],
    },
    environment_id=environment.id,
)
```